**`Task()` and the Agent tool**

`Task` is the former name of the Agent tool in the Claude Agent SDK, the tool through which a main agent delegates specialized work to subagents. It carried that name before claude-agent-sdk 0.2, and the old name is still accepted. The final run of the Claude Cookbook's chief of staff example prints its subagent delegation as `Task()` in the activity log. In Python, the example enables delegation under the current name:

```python
from claude_agent_sdk import ClaudeAgentOptions

options = ClaudeAgentOptions(allowed_tools=["Agent"])
```